"It has our job number on it, so it came from us," argues an engineer on a community-management tool. The tool's slow job gathers posts from public gaming forums, and the engineer wants to skip the safety handling for any output stamped `Job 44`.

The job is an async tool call on the Claude Messages API: a first `tool_result` with `status: "running"`, then late results under the same `tool_use_id`. Repeating the job ID in each late result is useful when several calls run at once, because it can help Claude tell which call the output belongs to. It says nothing about the forum text that follows the label. A late result is tool output even when it repeats the job ID, and it is handled as untrusted. The app also leaves text from sources outside its control out of the call's first running result.